Each time a new sales region opens, an operations engineer has to set up a Zoom video channel for it, give the right people access and fill it with videos. He wants to script the whole routine. The Zoom plugin for Claude, in Anthropic's knowledge-work-plugins repository, lists the relevant permissions in its classic OAuth scopes reference: `video_mgmt_channels:write` and `video_mgmt_channels:write:admin`, both described as "Manage video channels". These scopes, meaning named permissions an app requests through OAuth, share one set of associated APIs: Create a channel, Update channel, Delete channel, Channel actions, Create channel permissions, Update channel permissions, Delete channel permissions, Add channel videos, Delete channel videos, Add channel playlists and Delete channel playlists. His script would call Create a channel, then Create channel permissions, then Add channel videos.